Printing every thinking block would produce `Update:` lines with nothing after them, since reasoning blocks are empty when a Claude Messages API request uses the beta display value `"updates"` (beta `thinking-display-updates-2026-08-18`). A condition on the match case avoids that, so only blocks with text are printed. This Python SDK loop over the response also reports tool calls and text. The blocks that pass the condition are progress updates.

```python
for block in response.content:
    match block.type:
        case "thinking" if block.thinking:
            print(f"Update: {block.thinking}")
        case "tool_use":
            print(f"Tool call: {block.name}")
        case "text":
            print(block.text)
```